A freelance developer, Ingrid, has finished a prototype for a bakery chain. One leftover container of agent notes needs retiring, and writing a program for a single call seems excessive. A terminal command will do.

The container is a memory store, and the Claude API (beta) archives one through a POST that has no body. With her store's `memstore_...` ID in `MEMORY_STORE_ID` and her key in `ANTHROPIC_API_KEY`, she runs:

```bash
curl https://api.anthropic.com/v1/memory_stores/$MEMORY_STORE_ID/archive \
    -X POST \
    -H 'Content-Length: 0' \
    -H 'anthropic-version: 2026-10-21' \
    -H 'anthropic-beta: agent-memory-2026-07-22' \
    -H "Authorization: Bearer $ANTHROPIC_API_KEY"
```

`Content-Length: 0` marks the empty body, and the API key travels as a bearer token. Ingrid echoes the ID variable before pressing Enter, because there is no undoing an archive once it has happened.